After adding `ANTHROPIC_DEFAULT_MODEL=opus` to a shared workstation image, an IT technician named Grace wanted visible proof that Claude Code had picked it up before she handed the machines over.

The `/model` picker provides it. Running `/model` with no argument opens the picker, which includes a Default row. Claude Code resolves that Default option to the model named in `ANTHROPIC_DEFAULT_MODEL`, a variable available in v2.1.236 or later. When Default resolves that way, the row carries the label "Set by ANTHROPIC_DEFAULT_MODEL".

One condition overrides this. If an organization default model applies, meaning a default set by the organization's admin, the Default option doesn't resolve to the variable's model and the label doesn't appear. A missing label can also mean Claude Code is ignoring the variable, for instance because the model isn't available to the signed-in account.